List Effective Spend Limits is an endpoint of the Claude platform's organization API:

```
GET /v1/organizations/spend_limits/effective
```

It lists, for each member of the organization, the effective spend limit and the spend so far in the current period (period-to-date spend). Each per-member row of this effective-limit report is a `SpendSummary` object.